**Must I unarchive a project to fix its cost code?**

*Someone archived a claude.ai project that has the wrong label on it. My understanding was that archiving freezes everything.*

Leave it archived. The Admin API project tag endpoints, in beta for eligible Claude Enterprise organizations, read and set an archived project's tags the same way as any other project's. With the Python SDK:

```python
import anthropic

client = anthropic.Anthropic()
project_id = "claude_proj_01KGp4eZNug9ri4kE35RSppq"

current = client.beta.organization.apps.projects.tags.retrieve(project_id)
print(current.tags)

client.beta.organization.apps.projects.tags.update(
    project_id,
    tags={"cost_code": "CC-2075"},
)
```

The correction won't rewrite history, though. Usage counts toward the value that the project had when the usage occurred, so earlier spend stays under the old code. Archived also differs from deleted: a request for a deleted project returns a `404` error.